The runbook skill is one of the skills in the Operations plugin, which Anthropic publishes in its GitHub repository anthropics/knowledge-work-plugins. Its definition is in the file `operations/skills/runbook/SKILL.md`. The skill creates a step-by-step operational runbook for a recurring task or procedure, or updates one that already exists. The Operations plugin is designed primarily for Cowork, Anthropic's agentic desktop application, and it also works in Claude Code.